Resource-named ID fields such as `skill_id`, `message_batch_id` and `telemetry_destination_id` were added to delete responses in Anthropic Go SDK 2.22.0 (2026-12-14), which deprecated the generic `id` on those responses. Webhook event data changed the same way: named IDs such as `session_id` appeared and `data.id` was deprecated. Version 2.25.0 (2026-12-18) applied the pattern to Claude Tag delete responses, and version 2.26.0 (2026-12-21) to more delete responses.